After an hour of searching the Claude Rust SDK, the creator of a sample-library browser for music producers still hasn't found the helper a friend described: something that calls your functions for Claude automatically and can show output as it arrives.

The friend meant the tool runner, a beta helper that runs tools when Claude calls them, handles the request/response cycle and manages conversation state. The Rust SDK doesn't include one, in streaming form or any other. It exists in the Python, TypeScript, C#, Go, Java, PHP and Ruby SDKs, and all of those except PHP can stream from it.

Rust code uses the manual tool-use loop instead. The application handles tool calls, tool results and conversation management itself: it reads Claude's `tool_use` blocks, runs the matching function, such as a sample search, and sends back `tool_result` blocks.